**I moved a file into a different folder and Claude commented that Approvals did not run. Now I can't merge. What happened?**

Under an enforced Claude Approvals policy, this happens when a file moves between a path that rules cover and a path that they don't. A rule covers a path when it matches, its `mode` is `enforce`, and it has a `verdict`. On such a move, Claude posts a comment saying that Approvals did not run.

If GitHub requires the **Claude Approvals** check, you need permission to bypass that requirement in order to merge.

To keep it from recurring, cover every path with root rules in `.claude/approvals.yml` that omit the `if` key. Approvals reads policy files from the default branch, so that fix takes effect once it's merged.